**An unexpected backslash in a subagent's report**

A line beginning with `Human:` or `Assistant:`, or a tag like `<system-reminder>`, resembles what Claude Code itself produces. If a subagent's final report contains such text, it could be taken for a real piece of the conversation. Claude Code prevents that confusion by adding a backslash to the lookalike so that it comes across as plain text, with no words removed or changed. This edit is backslash insertion, performed by the subagent output scan that runs before Claude reads each report.